**Claude for Excel: keyboard shortcuts for opening it**

Claude for Excel, the sidebar that reads a workbook's tabs, formulas and cell relationships, opens with a keyboard shortcut that depends on the operating system:

- Mac: Ctrl+Option+C
- Windows: Ctrl+Alt+C

The two combinations share Ctrl and C and differ only in the middle key, which is Option on Mac and Alt on Windows. Claude for Excel is available on all paid plans.